**Q: I assumed that once my Claude agent asks the advisor for help, that turn is used up, so I've been splitting planning and tool use into separate requests. Is that necessary?**

No, you don't need that split. With the beta advisor tool in the Claude Messages API (type `advisor_20260301`), the executor, meaning the faster model handling your request, can run a web search, consult the advisor model and call your custom tools all within a single turn, provided those tools are listed together in `tools`. The advisor is a higher-intelligence model that reads the conversation and returns a plan or a course correction. That plan can shape the executor's next tool choices, so advice received partway through a turn can influence which tool gets called afterward.